A two-person studio making a garden-layout planner keeps a spreadsheet of the agreements behind each service it depends on, and the row for Claude login is blank. Claude login is part of Claude Platform OAuth, a Beta Service, which means prerelease software. It is provided under two things, and both go in the row:

- The studio's agreement with Anthropic, for example the Commercial Terms of Service at https://www.anthropic.com/legal/commercial-terms.
- The Service Specific Terms at https://www.anthropic.com/legal/service-specific-terms.

The Commercial Terms of Service are an example of such an agreement, so the studio records whichever agreement it actually has with Anthropic. A notes column can hold the beta warnings: endpoints, parameters and behavior can change during the beta, and Claude Platform OAuth might not be suitable for production use.